A reviewer comparing a Claude API response with the next request may notice that several blocks vanished from one turn: its `thinking` and `redacted_thinking` blocks, a client-side `tool_use`, an unpaired `server_tool_use`. That is the expected handling, and it does not fail the preserved-thinking prefix check for edited history, when three things hold. The omitted blocks came before the turn's final `fallback` block, they were left out from the first time the turn was sent back, and the `fallback` block remained where it appeared.